`BetaManagedAgentsAgentMessageEvent` is the event that carries the agent's reply in a Claude Managed Agents (beta) session stream read with the C# SDK. Its `Content` is a list of wrapped blocks. Selecting each item's `Value` unwraps it, `OfType<BetaManagedAgentsTextBlock>()` keeps the text blocks, and each of those has a `Text` property. Within a `switch (e.Value)` over streamed events the case reads:

```csharp
case BetaManagedAgentsAgentMessageEvent message:
    foreach (var text in message.Content.Select(b => b.Value).OfType<BetaManagedAgentsTextBlock>())
        Console.WriteLine(text.Text);
    break;
```